Someone working with Azure, .NET, Windows, Microsoft 365 or Power Platform may want Claude to draw on Microsoft's own documentation, API references and code samples. That official material is published on learn.microsoft.com. The Claude plugin marketplace offers a plugin that links Claude straight to that site and covers these technologies along with others. Its name is Microsoft Docs.